`user_id` and `email_address` inside the `actor` object identify who attested in this example of an `attested` Security posture activity from the Compliance API Activity Feed. The actor's `type` is `user_actor`, and it also carries `ip_address` and `user_agent`. For this activity, `created_at` marks the moment when the person attested, meaning recorded a statement about a security control.

```json
{
  "created_at": "2026-10-20T15:04:00.220114Z",
  "actor": {
    "type": "user_actor",
    "email_address": "priya@example.com",
    "user_id": "user_01WxYzAbCdEfGhJkMnPqRsTu",
    "ip_address": "192.0.2.34",
    "user_agent": "Mozilla/5.0..."
  }
}
```